The Model Context Protocol (MCP) GitHub repositories are not the place for usage questions, meaning questions about how to use MCP. The project asks people not to post them there, and it stopped taking them in the repositories because of spam. Issues remain the route for reporting problems, such as a bug, typo or unclear text in the specification or docs, or a problem with an SDK or tool.